The refresh action applies to a linked cloud account, one that you've proved to Anthropic you administer, when Claude Models on Google Cloud (Anthropic managed) or Claude Platform on AWS was set up after the link. It does two things: the account is verified again, and the account's new Claude Platform organization is linked to yours. That organization link isn't one you can undo yourself. Check for reasons to wait before refreshing, the same way you would before linking an account.